**`client.beta.sessions.events.tool_runner(...)` (Anthropic Python SDK)**

`client.beta.sessions.events.tool_runner(...)` is the session tool runner for managed agents in self-hosted environments. For each call the session is waiting on, it runs the matching tool, posts the result, and yields a `DispatchedToolCall`. Use it directly when you want to observe every call or wire up the workdir and poller yourself. It is a beta, async-only API. It sends no heartbeats for the work item, which is something the full worker, `client.beta.environments.work.worker(...)`, does.